**Is a wildcard deny enough to make telemetry destinations read-only?**

It is not enough on Claude Platform on AWS. Under a deny on `aws-external-anthropic:Create*`, `Update*`, or `Delete*`, workspaces can still be added to and removed from a destination. Closing every write route under `/v1/organizations/telemetry_destinations` requires six denied IAM actions. Three of them use verbs outside those wildcards: `TestAccountTelemetryDestination`, `AddTelemetryDestinationWorkspace` and `RemoveTelemetryDestinationWorkspace`. The other three are `CreateAccountTelemetryDestination`, `UpdateAccountTelemetryDestination` and `DeleteAccountTelemetryDestination`.